`otlp_protocol` is a required setting in the Claude admin console for Claude Enterprise organizations that route Claude for M365 telemetry (from the Excel, PowerPoint, Word, and Outlook add-ins) to their own OpenTelemetry collector. It accepts two values, `http/json` and `http/protobuf`. The choice does not always change the format that is sent: unless Anthropic has turned on Protobuf export for the organization, the add-in sends OTLP/JSON whichever value is selected.